**Q: Someone just added Claude to our team's Slack channel. What should I even say to it first?**

Start by asking what it can reach. With Claude Tag, where you give Claude work in Slack by mentioning `@Claude`, a good opening message in a new channel is:

```text
@Claude what can you access from this channel?
```

The reason is that what Claude can do differs from one channel to the next. Something it handled in another channel may not be possible in this one. Without this grounding, Claude may suggest tasks that it can't actually do where you are, so ask about access before you ask for ideas or hand over work.